Visitors to a natural history museum chat with a guide app whose system prompt covers every gallery, exhibit and house rule. The app runs Claude Opus 4.8 with `thinking: {type: "adaptive"}`, and even "Where is the whale skeleton?" is answered only after a pause for deliberation.

Large or complex system prompts can make Claude Opus 4.8 think more often than a developer wants. The triggering of adaptive thinking is steerable, so the museum's developer can keep it enabled and add guidance about when it is worth using:

```text
Thinking adds latency and should only be used when it will meaningfully improve answer quality — typically for problems that require multistep reasoning. When in doubt, respond directly.
```

The developer should then measure how this change affects performance, checking simple wayfinding questions alongside the harder ones about evolution or geology.